When a fix stops midway, does it count as wrong? The developer of a greenhouse climate-control dashboard has to decide before scoring her trial of Claude Fable 5.2, and Anthropic's handling on SWE-bench Pro, a coding benchmark, gives her a strict rule to follow.

Anthropic's Fable 5.2 runs used a cap of 16,384 tokens per turn. At `high` effort, the cap cut off 8 of 463 attempts, and each counted as a failure. At `low` effort it cut off none. One more `high` attempt was stopped before finishing by a safety monitor in the evaluation environment. It was scored as a failure too, although the changes made by then passed the tests; leaving it out would give 96.5% for `high`.

To score the same way, she counts every unfinished attempt as failed, records why it stopped, and reports any adjusted percentage separately.